For a support ticket system to set your Claude routing code in motion, two pieces are involved. The ticket system sends a webhook event, and your routing service exposes a public endpoint. A team that cannot expose one does not meet the requirement of this design. The design is known as push-based integration, in contrast to pull-based integration, where your own code fetches the latest tickets on a schedule.